An irrigation advisor for orchards asks Claude each morning to turn soil readings into watering plans. Its developer is tired of pasting a long-lived key into every deployment, and the hosting platform already hands each job a signed OIDC JWT.

Workload Identity Federation (WIF) on Claude Platform trades that JWT for a short-lived Anthropic token. The exchange is a call to `POST /v1/oauth/token` with a JSON body that follows the RFC 7523 `jwt-bearer` grant. Four fields are always required:

```json
{
  "grant_type": "urn:ietf:params:oauth:grant-type:jwt-bearer",
  "assertion": "eyJhbGciOiJSUzI1NiIs...",
  "federation_rule_id": "fdrl_...",
  "organization_id": "<organization UUID>"
}
```

The `grant_type` value never changes. `assertion` carries the identity provider's JWT, `federation_rule_id` names the federation rule to evaluate, and `organization_id` is the Anthropic organization's UUID. A rule enabled for all workspaces or for more than one also needs `workspace_id`. The Anthropic SDK can build this request from environment variables.